**Which changes get a security review after Claude replies**

A file rewritten by a Bash command or a subagent gets the same scrutiny as one changed by Claude's edit tools, because the check works from a git diff of the working tree for the whole turn (your message plus Claude's work and reply). That diff goes to a separate, security-focused Claude review. Two limits apply: 30 changed files per turn, and three consecutive firings before control returns to the user. This behavior is the end-of-turn review of Claude Code's security-guidance plugin, which needs a git repository and does nothing, without notice, outside one.